**Learning outcomes of AI Fluency for Scientists (beta)**

AI Fluency for Scientists (beta), a Claude Academy course, sets out three abilities that learners have by the end. The first is getting help with the analysis of sensitive data without sharing the data itself. The second is asking for answers that can be checked, with the code, assumptions and sources shown. The third is handing off a whole workflow and then testing whether the result can be trusted.